**Q: What are my options for getting other people in a meeting to see or open my Zoom App?**

The Meeting Action APIs of the Zoom Apps SDK (`@zoom/appssdk`) are the place to look. The API reference in the Zoom plugin for Claude lists five methods in that category: `shareApp()`, three for sending app invitations, and `showAppInvitationDialog()`.

```javascript
await zoomSdk.shareApp();
await zoomSdk.sendAppInvitation({ participantUUIDs: ['uuid1'], action: 'open' });
await zoomSdk.sendAppInvitationToAllParticipants();
await zoomSdk.sendAppInvitationToMeetingOwner();
await zoomSdk.showAppInvitationDialog();
```

Only `sendAppInvitation` takes options: an array of `participantUUIDs` and an `action`, shown as `'open'`. The other four, including `sendAppInvitationToAllParticipants()` and `sendAppInvitationToMeetingOwner()`, are shown with no arguments.